**If a Claude model accepts effort at all, it accepts all five values. Correct?**

Not correct. Effort, passed as `effort` inside `output_config`, sets how many tokens Claude spends on a response, and the levels on offer differ by model. In particular, `xhigh` and `max` are supported only on certain models. The Effort documentation lists them under "Models that support `max` and `xhigh`".

When you sweep the levels, remove whichever ones your model lacks. Anthropic's Python example uses `claude-opus-5-6` and loops over this tuple:

```python
("low", "medium", "high", "xhigh", "max")
```

For a model that has neither of the top two levels, shorten it:

```python
("low", "medium", "high")
```

Check support again each time you point the sweep at another model.